To get a risk assessment that also shows which rules were triggered, an organization can have Claude apply the rules of a custom risk model to fraud intelligence results. This depends on one condition: the custom risk model has to be configured. When it is, Claude can retrieve the rules and run them against results from Trustfull, using the Trustfull connector on the Claude marketplace.